**Pull request description: move all services off the beta user profiles namespace**

**Problem.** Our services read `enforcement_status` and `enforcement_actions`, the two fields in which Claude Platform reports Anthropic's restrictions and bans on a user profile. Several services receive profiles with neither field, and listing profiles with the `enforcement_status[]` filter returns a `400`.

**Cause.** Both symptoms occur when the `anthropic-beta` header contains `user-profiles-2026-09-04` or any earlier user profiles beta. None of our code sets that value. Some releases of the beta namespace in the SDKs and the CLI add a user profiles beta to the header on their own.

**Change.** Every caller now uses the non-beta namespace.

| Caller | Before | After |
| --- | --- | --- |
| Python | `client.beta.user_profiles` | `client.user_profiles` |
| TypeScript | `client.beta.userProfiles` | `client.userProfiles` |
| C#, Go | `client.Beta.UserProfiles` | `client.UserProfiles` |
| Java | `client.beta().userProfiles()` | `client.userProfiles()` |
| PHP | `$client->beta->userProfiles` | `$client->userProfiles` |
| Rust | `client.beta().user_profiles()` | `client.user_profiles()` |
| CLI scripts | `ant beta:user-profiles` | `ant user-profiles` |

**Left alone on purpose.** Other betas in the `anthropic-beta` header stay. Only the user profiles beta needs to go.

**Reviewer checks.**

- Confirm that no outgoing user profile request lists a user profiles beta in `anthropic-beta`.
- Retrieve one profile and confirm that both enforcement fields are present.
- List profiles with `enforcement_status[]=restricted` and `enforcement_status[]=banned`, and confirm that the `400` is gone.